Olivier runs a small consultancy, and everything he sends to clients is supposed to look and sound like his firm. He has started producing reports on client figures with Claude and wants the files and the wording to match his house style.

The `story-brand` skill in the Zebra BI plugin for Claude handles this. It sets the brand that data stories are dressed in, which covers the PDF, the PowerPoint deck and the Excel workbook around the Zebra BI charts. It also sets the voice in which the narrative is written. A data story here is the plugin's account of a dataset, with a key message, supporting messages and charts. Olivier uses the skill to set both things: the look of the exported files around the charts and the tone of the text.